**When does `THREAT_MODEL.md` get written in the Cookbook vulnerability agent? First prompt?**

The second one. The Claude Cookbook vulnerability detection agent (April 22, 2026, Claude Agent SDK in Python, `claude-opus-4-7`) runs two turns in one `ClaudeSDKClient` session:

```python
async with ClaudeSDKClient(options=tm_options) as tm_agent:
    await tm_agent.query(BOOTSTRAP_PROMPT)
    draft_tm = await collect(tm_agent.receive_response())
    await tm_agent.query(INTERVIEW_PROMPT)
    await collect(tm_agent.receive_response())
```

`collect()` is the notebook's helper that drains each response, and `tm_options` sets `allowed_tools=["Read", "Write", "Edit"]`. The bootstrap prompt says not to write files yet, and in the sample run that turn only read the source and produced a draft, which was printed. The interview turn, given the application owner's answers, used the built-in Write tool to save the refined model as `THREAT_MODEL.md` in the target directory.